A city council aide, Daniel, has a budget PDF with tables spread over many pages, and the councillor wants them in one spreadsheet.

The advanced table extraction in the `pdf` skill of the research-agent demo (anthropics/claude-agent-sdk-demos) pairs pdfplumber, which finds the tables, with pandas, which holds them as DataFrames. Empty tables are skipped. For each remaining table, `table[0]`, the first row, becomes the header and `table[1:]` becomes the data. `pd.concat` with `ignore_index=True` joins them, and `to_excel` writes the spreadsheet with `index=False`.

```python
import pdfplumber
import pandas as pd

with pdfplumber.open("document.pdf") as pdf:
    all_tables = []
    for page in pdf.pages:
        tables = page.extract_tables()
        for table in tables:
            if table:
                df = pd.DataFrame(table[1:], columns=table[0])
                all_tables.append(df)

if all_tables:
    combined_df = pd.concat(all_tables, ignore_index=True)
    combined_df.to_excel("extracted_tables.xlsx", index=False)
```